**`helm get values` for the retention value in a rollback**

```
helm get values <release> --namespace <namespace>
```

Run this command for each release of the sandbox chart to read your usual `dispatcher.retentionDays` when rolling back self-hosted Claude Managed Agents. On Docker Compose, read `CMA_SANDBOX_WORKSPACE_KEEP` in the newer release's `.env`. The old release's files can lack this workspace retention value or hold an older one. If you read a temporary `0`, such as one set for a pause, a rollback, or a restore, note the value from before it. If you can't find the value, note `0`, unless you're sure that nobody set one.